**Pi Security and the Claude Compliance API**

Pi Security uses the Claude Compliance API, Anthropic's API for giving security platforms access to Claude activity, to understand how engineering teams build with Claude. It looks at the tasks they delegate, the workflows they follow, and where security-relevant decisions happen. With that understanding, its agentic application security guidance reflects real development practice and catches risk earlier in the SDLC (software development lifecycle).